An engineering manager buying a security product asks the obvious question: will his team have to work out which language model to run for which job? At Semgrep the vendor takes that on, according to Anthropic's case study. Semgrep evaluates models so that it uses the best LLM for each security task, from filtering false positives to generating remediation guidance. Staff Engineer Bence Nagy said, "We benchmark models against real-world data, constantly monitor performance across over 1000+ customers and let the results guide us." Product Marketing Manager Chushi Li explained the division of labor: "Operating at the application layer, we see model benchmarking and selection as our responsibility—not the customer's." Li added that anyone can request a specific model, though customers generally trust Semgrep to choose for them on a per-task basis.